When a self-hosted Agent Proxy in Claude Code, one of its runners, or a session fails, the first question is whether the proxy itself is working. Three probes answer it: query `/readyz` for readiness, run `claude self-hosted-agent-proxy doctor`, and read the proxy's log for forwarded-request lines. Do all of this from the machine hosting the proxy and under the account the proxy runs as. These probes are the Agent Proxy health checks.